**Q: Engineer here. I assumed discernment-nudge stays out of anything software-related. True?**

Only partly, because the skill draws a line inside software work. Anthropic's discernment-nudge skill (anthropics/skills) normally has Claude append 2-3 follow-up questions to answers a user will act on. It tells Claude to skip them for code the user will execute, since running the code is the verification. Architecture advice is handled differently. There is no quick way to run it and see the result, so the skill considers assumptions about team size, stack and conventions worth surfacing. A script you are about to run gets no follow-up questions, while a recommendation on how to structure a system can get them.